Oliver's Postgres server allows 50 connections, and he assumes his company's Claude apps gateway, which developers sign in to from Claude Code, can use all 50. A monitoring tool holds two of them.

The gateway's share is smaller. Take the database's `max_connections`, then subtract what the database reserves and what other clients hold. PostgreSQL reserves `superuser_reserved_connections`, three by default. A managed service can reserve more, so its documentation needs checking.

Oliver autoscales to at most six replicas, his rolling updates start at most two extras, and each replica uses the default `store.max_connections` pool of five:

* Needed: (6 + 2) × 5 = 40 connections
* Left for the gateway: 50 − 3 − 2 = 45 connections

Forty is at or below 45, so the deployment fits.